A latency lever is a change that may shorten the wait in a Claude API application, such as fast mode or a longer cache duration. Four kinds of fact about a lever should be checked against the live documentation before anyone relies on them: its availability, its parameters, its limits and its price. When no figures can be obtained, none are stated, and the change's effect is sized as largest, medium or small.